A podcast producer, Elena, has a server that renders episode cover art and short sound previews. She wants an AI assistant's tool call to return the actual picture and clip, and so far she has only managed to send back written descriptions of them.

Model Context Protocol (MCP) tool results, as defined in specification version 2026-07-28, include image and audio content items for this purpose. Both carry the file's bytes as base64-encoded text in `data`, with a `mimeType` naming the format. The cover art goes in an image item and the preview in an audio item:

```json
{ "type": "image", "data": "base64-encoded-data", "mimeType": "image/png" }
```

```json
{ "type": "audio", "data": "base64-encoded-audio-data", "mimeType": "audio/wav" }
```

Elena's server encodes each file in base64, sets the matching MIME type, and returns both items in the result's `content` field.